**We set a company default design system in Claude, so I figured it overrides everyone's choice. Yet my deck didn't use it. Why?**

The default is already selected when teammates start a deck or a design, but it doesn't replace a design system you've already picked on the same device. Look at the chip under the message box. If it reads No design system, or you want a different one, select it in + > Design system. To use none on purpose in a conversation, clear every checkbox so that the chip reads No design system. Design systems, which give Claude your brand's colors, type and components, are in beta on Pro, Max, Ultra, Team and Enterprise plans.